**Q: A URL that works in my coworker's admin script isn't usable for my organization. Is there a separate hostname for claude.ai orgs that I missed?**

No second hostname exists. The whole Admin API lives under one base URL:

```
https://api.anthropic.com/v1/organizations/
```

What differs is the organization behind the request. Claude Console (Claude Platform) organizations and Claude Enterprise (claude.ai) organizations each reach their own subset of those endpoints. Workspace endpoints, for example, are open to Claude Console only, while group endpoints are open to Claude Enterprise only. Members and invites work for both.

Each organization type also authenticates with a different kind of Admin API key. If your coworker's script targets the other organization type, both the key and the set of callable endpoints are different from yours.